**Q: What's Anthropic's Outside Business Activity Request Form for?**

It expedites conflict-of-interest (COI) review for Anthropic employees who want to consult or join a nonprofit board. The form is the basis of one of four Claude-powered workflows that Anthropic's legal team uses in daily practice. Before it existed, Anthropic's employment lawyers were spending significant time on routine COI form reviews. Anthropic says the workflow takes those routine cases off their plate, although Claude's recommendation on a request still goes to lawyers for approval.